# Four questions that sort a tool into a permission policy

Claude Managed Agents (beta) offers three values for a tool's `permission_policy`. `always_allow` lets the server allow the call, `always_ask` holds it for your approval, and `auto` has the server evaluate it and then allow, deny or pause it. Ask these questions in order and stop at the first yes.

1. **Can the tool move money?** Payments, withdrawals, transfers and payouts take `always_ask`, with a person approving each call. `always_allow` and `auto` are both unsuitable.
2. **Does it make changes outside the sandbox that you cannot undo?** Choose `always_ask`, whether the tool is `bash`, `write`, `edit`, an MCP tool that changes data, or a custom tool.
3. **Should relayed end-user text or tool-result text be insufficient to make it run?** Choose `always_ask`. `bash` lands here whenever you relay end-user text.
4. **Is it `read`, `glob` or `grep`?** Choose `always_allow`, since these read sandbox files and change nothing.

Most remaining tools take `auto`. (`web_search` has a test of its own, based on what a query might contain.)

Next, check what happens where you set nothing:

- **Agent toolset.** The default is `always_allow`, so `bash`, `write` and `edit` run every call unapproved until you change them.
- **Custom tools.** The default is also `always_allow`, which hands every call to your application without a check. Your application runs these tools, so it should run only the calls that are allowed, and a money-moving call only after a person has approved it.
- **MCP toolsets.** Put `always_ask` in `default_config` and set `auto` tool by tool in `configs`. A tool without its own policy, including one the MCP server adds later, then waits for approval.